On her first week at a packaging supplier, Lucía has not yet been given logins for the company's sales systems, but she already has calls on her schedule. Anthropic's sales plugin, from the knowledge-work-plugins repository, has a way to do each task with no tools connected.

To summarize a call and follow up, she pastes notes or a transcript. To review pipeline (open deals) and forecast, she uploads a pipeline export. Account research and outreach drafts come from web search and the context she supplies. For call prep, she describes the meeting.

Two tasks end with a step she does herself. For updates to the CRM, the customer records system, she gets a checklist to apply by hand. For booking a meeting, she gets a draft invite to send herself.